Suppose a debugging assistant built on the Claude API gives thin answers to hard bugs, while a second app spends too much time and money on everyday questions. The first needs Claude to think more readily and deeply, and the second needs the reverse. If the mismatch is limited to a single turn, the prompt can steer the thinking. Otherwise, one control handles both cases: effort, raised for the first app and lowered for the second.